`ANTHROPIC_AUTH_TOKEN` holds the interactive `org:admin` token that the Anthropic SDK and the `ant` CLI send to the Claude Admin API. Once it is exported, both send it on every call from that shell, whichever profile is active. Use the latest `ant` CLI, and sign in and make requests in one shell kept for administration. Note the profile marked with an asterisk so that you can switch back. `ANTHROPIC_API_KEY` must be unset, or the key is used instead of the token.

```bash
ant profile list
unset ANTHROPIC_API_KEY
ant auth login --profile admin --admin
export ANTHROPIC_AUTH_TOKEN=$(ant auth print-credentials \
  --profile admin --access-token)
```